A hotel group's status page shows Claude as on in a reservations channel that several Slack workspaces share. Staff there report that Claude stays silent, and the developer suspects a bug in the page.

The page may be reporting exactly what the Claude Tag API returned. In this beta API, open to Claude Enterprise organizations only, a channel can inherit `enabled: true` from its setup under another workspace of its Enterprise Grid, when neither the channel nor its own workspace sets `enabled`. A read with inherited values (`include_inherited` set to `true`) returns that `true`.

For channels shared across workspaces, however, Claude might go by the organization's Slack defaults alone, and no API response reveals when that happens. The developer should compare the reading with the Slack defaults, which an organization owner changes in claude.ai, and label such channels on the page as uncertain.